**Three kinds of work the Claude Tag API handles**

The Claude Tag API is a beta for Claude Enterprise organizations that run Claude Tag, Claude as a teammate in Slack. It does three main jobs:

- It changes how Claude behaves in a Slack channel or workspace.
- It audits settings, showing which ones apply and where each comes from.
- It gives Claude access to the organization's tools through Claude Tag Bundles. A Bundle is a named set of access to tools, attached to a channel or workspace.